**Q: In the claude-for-manufacturing plugin, does `breakdown-diagnosis` translate our plant's downtime reason codes into some standard list before the daily report sees them?**

No. Version 3 of the downtime record contract, in the claude-for-manufacturing plugin of Anthropic's claude-plugins-official repository, defines the record that the `breakdown-diagnosis` skill emits and the `daily-production-report` skill consumes. Its `reason_code` field carries the plant's own code verbatim, and the contract's instruction is "Do not remap it to a canonical vocabulary on the way across." If the plant recorded a stoppage under a code such as `MECH-04`, the record that reaches the report holds exactly that value:

```yaml
reason_code: MECH-04
```